**"is not in your organization's allowed models" after running `/fast`**

This refusal in Claude Code arises when turning on fast mode would move the session to a model the organization hasn't permitted. On the Anthropic API, `/fast` switches most models without fast mode to Opus 5.5 by default. Starting from a permitted model that itself supports fast mode sidesteps the refusal, since `/fast` then keeps the current model and simply speeds it up. The organization setting that decides which models are permitted is the `availableModels` allowlist.